Fatima administers her company's GitHub organization. This morning a new QA engineer told her that he had tried to bring a private test-automation repository into Claude, lacked the permissions to allow it, and asked for access. He wants to know what happens next and when he can start.

His request went through the Claude GitHub App, which is where users of Claude's GitHub integration either grant access to private repositories or ask for it. When someone without the necessary permissions submits a request, the administrators of the GitHub organization receive an email notification about it. Fatima should therefore look in her email for that notice. The engineer has to wait for an administrator's approval. Once the request is approved, he can sync the repository and access it in Claude.